Sending a data answer or chart to Slack or by email can be done from Claude, with one condition: Claude asks for the user's confirmation first. For work that gets repeated, users can run their team's Playbooks. Both the sharing feature and the Playbooks belong to Coefficient SuperAgent, according to that data agent's listing in the Claude marketplace.